**The `signal` option of the TypeScript `EnvironmentWorker`**

The `signal` option passes an abort signal to `EnvironmentWorker`, the TypeScript SDK class that runs tools for self-hosted Claude Managed Agents (beta). In a container dedicated to one session, the entrypoint supplies `controller.signal` along with `client` and `workdir`, then calls `handleItem()` to service the work item that was already claimed. Two `process.once` handlers call `controller.abort()` on `"SIGTERM"` and `"SIGINT"`; the worker registers none itself. Aborting cancels the worker, and a cancelled worker still uploads changed memory files.

```typescript
const controller = new AbortController();
process.once("SIGTERM", () => controller.abort());
process.once("SIGINT", () => controller.abort());

await new EnvironmentWorker({ client, workdir: "/workspace", signal: controller.signal }).handleItem();
```